The Riverside connector, listed in the Claude marketplace, links Claude to Riverside, a platform for making videos and podcasts. After the connection is made, Claude can read the user's Riverside transcripts and understand what their recordings contain. The marketplace listing names this access first, and then describes the work Claude can do on the content, such as finding moments across episodes and cutting clips.